**Three things to record, one type to set**

Criteria, date and result are what you record when you test customers for zero data retention (ZDR) on Claude Platform using eligibility criteria that Anthropic has approved in writing. If no such approval exists, you get Anthropic's eligibility list instead. The list also serves as a second check for customers who fall short of your approved criteria. Customers who do meet those criteria are marked with the type `policy`.